State taxes are left out of the quarterly estimate prepared for a fictional freelancer, and retirement contributions, home office and vehicle are not applied either. The estimate also rests on three assumptions: a federal bracket, a sole proprietor structure, and a yearly profit obtained by multiplying Q1 by 4. All of these are gathered for an accountant to review in the assumptions list that closes the example summary of tax-season-organizer, a skill in Anthropic's Small Business plugin.